# Choosing a Compliance API activity type for joins and departures

People enter and leave an organization by several routes, and the Compliance API feed at `GET /v1/compliance/activities` gives each route its own activity types. Pick the values for the `activity_types[]` filter by the question you are asking.

**Did the organization invite a particular person?** Use the user invite types: `org_user_invite_sent`, `org_user_invite_re_sent`, `org_user_invite_accepted`, `org_user_invite_rejected` and `org_user_invite_deleted`.

**Did an admin change the member invites setting?** That switch is logged as `org_member_invites_enabled` or `org_member_invites_disabled`.

**Did the organization's invite link change?** Look for `org_invite_link_generated`, `org_invite_link_disabled` and `org_invite_link_regenerated`. A regeneration also means that the earlier link was invalidated.

**Did the person ask to join?** The request itself is `org_join_request_created`. An admin's approval is `org_join_request_approved`, an instant approval is `org_join_request_instant_approved`, and dismissals are `org_join_request_dismissed` or, in bulk, `org_join_requests_bulk_dismissed`.

**Is the subject a proposal to join a parent organization?** Those proposals do not use the join request types. Creation is `org_parent_join_proposal_created`, and the approve or reject decision is `org_join_proposal_decided`.

**Did someone leave, or were they removed?** A user who removed themselves appears as `org_user_left`, while a user removed from the organization appears as `org_user_deleted`. A query for all departures needs both.

**What happened to their shared work?** `org_user_shares_retained` shows that a member left or was removed while their projects, skills, plugins or chats were still shared, and that those shares were kept.